Felix builds a support-triage service on the Claude Agent SDK. His logs show "There's an issue with the selected model", with no suggestion about what to run next, and he has been matching on that text to detect the failure.

The error means the configured model name was not recognized or the account lacks access to it. The Claude Code CLI appends a hint such as `Run /model`, but the Agent SDK omits it because the model is set programmatically.

Felix corrects the model in code. In TypeScript, he sets `model` on `Options`. In Python, he passes it to `ClaudeAgentOptions`, here with an alias for the Anthropic API:

```python
ClaudeAgentOptions(model="sonnet")
```

For detection, he handles the structured `model_not_found` error in place of text matching. That handler can surface his own retry or show operators a model picker.